Sidekick, Shopify's AI-enabled commerce assistant, orchestrates parallel and sequential tool calls when a merchant's question requires multiple pieces of information. According to Anthropic's Shopify case study, each of those calls benefits from Google Cloud's reduced latency, and every hundred milliseconds saved per tool call compounds into natural, flowing conversations. Sidekick was using Claude Sonnet 4.5 at the time of the case study.